**Carrying agent findings from one session to the next on the Claude API**

Information inside a context window does not carry into a new session unless it is written somewhere outside that window. An agent can save its findings to external files and read them back when a later session starts. This costs extra tool calls, and sparse or poorly organized notes give the next session little to build on, since only what the agent decided to save is available. The Claude API feature for this cross-session persistence is the memory tool, identified as `memory_20250818`.